**Modeling Claude Tag API setup errors as Python types**

Typed definitions make it clear where each value of an error body lives. The classes below describe a channel setup error from the Claude Tag API, which is in beta and open to Claude Enterprise organizations only. The class names are our own, and the keys are the API's.

```python
from typing import TypedDict

class SetupDetails(TypedDict):
    error_code: str        # "slack_channel_set_up_settings_refused"
    slack_channel_id: str  # "slch_011CZkZmRt4vNq8sHbYw2KdX"

class SetupError(TypedDict):
    type: str              # "invalid_request_error"
    message: str
    details: SetupDetails

class SetupErrorBody(TypedDict):
    type: str              # "error"
    error: SetupError
    request_id: str
```

There are two `type` keys. The outer one is `"error"`, and the inner one names the kind of error. `request_id` sits at the top level, beside `error`.

An ID inside an error is unusual, and the reason is the request's structure. Setup has two steps, setting the Slack channel up and then applying its settings. A channel setup error reports that only the first succeeded, so a channel was created and its ID is handed back.

The type can't express one hazard. With `slack_channel_set_up_settings_conflict` (`409`), a different change overlapped the request and might have removed or replaced the channel. No setting was stored, apart from the reply mode exception. Don't rely on that `slack_channel_id`, and send the setup request again if the channel is still wanted.

Other errors put different keys in `details`, so `SetupDetails` shouldn't be reused for them. For instance, `repository_not_available` (`400`) lists offending entries in `error.details.repositories`. Those are added entries that name nothing Claude's GitHub App reaches in a GitHub organization connected in claude.ai, and each should be compared with that connection and the App's installation.